Either verdict on `not_checked` has a cost. The value shows up in `sensitivity_labels.type` of an Inference hooks file frame (Claude Enterprise) when Anthropic didn't read an upload's Microsoft Purview labels or the read didn't finish. Label reads are part of the beta, and files that can hold a label give this answer while Anthropic pauses reads. An AI security server that denies it will at times block harmless files, since a read can be skipped, slow or failed. One that allows it lets labeled files through whenever a read is skipped or fails, including during a pause.